**Worked example: one Claude Code task from request to published page**

Priya asks Claude Code to fix a slow report query and show her the timings. A chat-based assistant would reply with text for her to apply herself. Claude Code has tools that let it act, so it can read files, run commands and make changes on its own while she watches, redirects or steps away. This workflow is called agentic coding.

The work follows the agentic loop, the cycle Claude goes through for every task:

1. **Gather context.** Claude reads the query file.
2. **Take action.** It edits the query.
3. **Verify results.** It runs the benchmark, and the output informs the next step.
4. **Repeat** until the task is done.

During the second pass, Priya interrupts to say the schema must stay unchanged. The loop can be interrupted at any point for this kind of redirection.

Her session is in auto mode, a permission mode where a classifier model reviews actions in her place, so most of them run without a prompt. The classifier looks for scope escalation, untrusted infrastructure and prompt injection, and it blocks actions it judges risky. One command matches an explicit ask rule she wrote, and Claude Code asks her before running it.

For the timings, Claude Code publishes an artifact: a live, interactive web page at a private URL on claude.ai. After another benchmark run the session republishes, and the page updates in place. Priya later finds it in the gallery that also holds her artifacts from claude.ai conversations. How she can share it depends on her plan.